**How do I create an agent and see the ones I already have with Claude Managed Agents for Amazon Bedrock?**

Both operations in the beta Claude Managed Agents API for Amazon Bedrock share one path, `/anthropic/v1/agents`, and the HTTP method decides which one runs. A `POST` to that path is the Create Agent call, and a `GET` to it is the List Agents call.

```
POST /anthropic/v1/agents    # Create Agent
GET  /anthropic/v1/agents    # List Agents
```

Neither path contains an agent ID. The calls that act on one particular agent, such as retrieving, updating or archiving it, add `{agent_id}` after `/anthropic/v1/agents`.